One shared function builds every request for a real-estate listing writer on Claude Opus 5.6, and it always attaches the backup-model setting. The developer now adds a hand-written retry for refusals and reuses that function, rewording the prompt a little along the way.

His retry sends a fallback credit token, and Claude Platform has two rules for that case. First, the `fallbacks` field must be removed from a request that sends a credit token, so the shared function needs a branch that omits it. Second, a retry that redeems a credit may change only what the credit's fields-that-must-match rules allow. He has to check any edit, including the rewording, against those rules before making it.

The retry's `model` also has to be permitted for Claude Opus 5.6: `claude-opus-5-5`, `claude-opus-5` or `claude-opus-4-8`.